A general counsel oversees regulatory, commercial, corporate, product and litigation work, and asks which monitoring agents she could have deployed and which parts of them can actually change files.

Anthropic's anthropics/claude-for-legal repository offers five Claude Managed Agent templates: `reg-monitor` for regulatory feeds, `renewal-watcher` for contract renewals, `diligence-grid` for virtual data rooms, `launch-radar` for product launches needing legal review, and `docket-watcher` for court dockets. Each template splits its work among leaf workers, the subagents that its orchestrator calls. In every template only the last of them, the writer, has the `Write` tool: digest-writer, alert-writer, grid-writer, memo-writer and tracker-writer respectively. The workers that read and analyze material earlier in the chain cannot write, so her answer to the second question is one worker per agent.